Copilot Money is a personal finance app that brings spending, budgets, investments, and net worth tracking together in one place. It has a listing in the Claude marketplace at claude.com/marketplace/plugins/copilot-money, where it appears under the tagline "Your money, organized." The listing offers a connector, a link between the app and Claude that a user sets up through the "Add to Claude" button.